"We only listed the `/tickets` path, so nothing else on that host is reachable," a developer at a parking app tells the operator. The same host and port also serve an internal reporting service that accepts any request from the office network.

On self-hosted Claude Managed Agents the claim is wrong. The setting in question belongs to workload authorization grants, the beta feature that gets each agent an OAuth access token:

```yaml
agent_identity:
  wag:
    authorization_servers:
      - issuer: https://login.example.com
        urls:
          - https://mcp.example.com/tickets
```

The `urls` setting doesn't limit where MCP requests go. Anyone who can save an agent or start a session can have the server send MCP requests to any path on the allowed hosts and ports. Never allow a port where a service trusts requests from your network. The documentation in the release's archive covers other ways to protect such a service.